**What makes a Claude skill trigger**

For Claude to understand when a skill applies, the author has to state two things: what the skill does, and the particular triggers or contexts that call for it. Both go in one place in the YAML frontmatter at the top of SKILL.md. The skill-creator skill, from the financial-analysis plugin in Anthropic's `anthropics/financial-services` repository, calls that place the skill's primary triggering mechanism. It is the `description` field.